**Q: I'm fairly new to this. I call Claude Models on Google Cloud (Google managed) through the Python SDK, with prompt caching and the Resumable Messages beta. I heard request fields need a special order. How do I handle that from an SDK?**

With the Python SDK you skip the ordering and do something else: leave `max_tokens` unchanged across the entire turn, from the first request through each request that resumes it with a resumption token. A resuming request is normally allowed to change `max_tokens`, but in this setup you should choose one value and reuse it.

The same advice covers three other SDKs, where the name differs:

* PHP: `maxTokens`
* Java: `.maxTokens()`
* Go: `MaxTokens`

The ordering rule you heard about, placing `messages` before `resumption` and any other top-level field that changes, is what this replaces for the Python, Go, Java, and PHP SDKs on that platform.